Every night a workflow in Samir's github.com repository regenerates API client code and opens a pull request. This morning a check on it is red, and Claude, which he expected to step in, hasn't.

The author of that pull request is `github-actions[bot]`, and PR Steward, the Claude Code feature that watches pull requests, doesn't start by itself for that author. It says so in a comment: `PR Steward didn't start: it doesn't start by itself on a pull request from github-actions[bot]`.

To start PR Steward on that pull request, Samir posts a comment:

```
@claude steward
```

The command has to open a new top-level comment rather than an edited one, and it has to come from an account with write access.